**Fetching daily Claude API costs from a shell**

Someone who wants an organization's Claude API spending in USD, day by day, has two endpoints to choose between. For new work the right one is `GET /v1/organizations/analytics/cost`, part of the Usage and Cost Analytics API. An existing integration may still run a command like this one:

```bash
curl -G https://api.anthropic.com/v1/organizations/cost_report \
    -H 'anthropic-version: 2026-10-21' \
    -H "Authorization: Bearer $ANTHROPIC_API_KEY" \
    -d 'starting_at=2024-10-30T23:58:27.427722Z'
```

That command calls Get Cost Report (`GET /v1/organizations/cost_report`), the older endpoint from the legacy Usage and Cost API.